**Vaults in Claude Managed Agents**

Vaults are the credential store of Claude Managed Agents: they hold credentials that Anthropic manages on the developer's behalf. A vault can contain two categories of credential. The first is MCP credentials, for authenticating to Model Context Protocol servers, with the types `mcp_oauth` and `static_bearer`. The second is environment variables, with the type `environment_variable`. A session attaches vaults through `vault_ids` when it is created:

```json
{
  "agent": "agent_abc123",
  "environment_id": "env_abc123",
  "vault_ids": ["vlt_abc123"]
}
```